Multiagent orchestration in Claude Managed Agents, specifically the `multiagent_20261001` type, was the mechanism under test when Anthropic measured Claude Opus 5.5 with Claude Haiku 5.5 subagents between October 21 and 23, 2026. The setup was narrow: a single predefined agent served as the subagent, and both inline agents and dynamic workflows were switched off. The workload was 134 repository coding tasks. Each received five attempts per run over three runs, and tests hidden from the agent decided pass or fail.